400, 401 and 403 from the Compliance API's Security posture endpoint arrive in the standard Compliance API error body. A 400 `invalid_request_error` means that `anthropic-version` is missing or invalid, that the Compliance API is not enabled for the parent organization, or that the request has a query parameter; `error.message` names what to fix. A 401 `authentication_error` means that the key in `x-api-key` is missing, unrecognized, or neither a Compliance Access Key nor an Admin API key. A 403 `permission_error` usually means that the key lacks both `read:compliance_org_data` and `read:org_audit`.